Humach, a customer experience solutions provider, built its solution on Claude in Amazon Bedrock together with the AWS partner Innovative Solutions. According to the Claude customer case study on Humach, that solution led to a 15-20% increase in operational efficiency. The case study attributes the gain to optimized Custom Language Model responses. Custom Language Models (CLMs) are the part of Humach's mAI Pilot platform that processes and indexes client-specific content into tailored knowledge bases.